`delivery_health.traces` on `anthropic_beta_telemetry_destination`, in the Anthropic Terraform provider, reports the most recent results of the deliveries of spans to an OpenTelemetry destination. It has three read-only strings:

- `last_error`: a message that describes the most recent failed delivery
- `last_error_at`: the time of that failure
- `last_success_at`: the time of the most recent successful delivery

`last_error` and `last_error_at` are `null` until a delivery first fails, and `last_success_at` is `null` until one succeeds.